**A cheaper Claude model that gets stuck only at hard decisions**

Some workloads run well on a lower-cost Claude model except at the difficult decision points. Adding a second model for the first one to consult is an option there, known as the advisor strategy. Its benefit is conditional on consultations really happening. Before adopting it, find out what the workload would cost on the advisor's model by itself at low effort, and record how frequently your model asks the advisor for help.